A user types a request into a coding agent, and the first thing that happens is a tool call, with no sentence explaining the plan. If users should hear what is coming before any tool runs, prompt the model to write an opening line. This behavior, where the initial call might arrive unannounced, is a known difference of Claude Fable 5.2 from the communication defaults of Claude's latest models.